A finance director notices that her company has already committed spending to Anthropic, and the IT department has now asked for a tool to secure and manage its devices. She wants to know whether the purchase can count against what the company has already agreed to. For Tanium Cloud it can. Tanium Cloud is available through the Claude Marketplace, and its listing states: "If you have an existing Anthropic commitment, you can apply it here." The condition is that the commitment already exists, which it does in her case. The Tanium Cloud listing carries a "Request to buy" option and invites buyers to "Contact our team to find the right path for your organization," so the director's next step is to make that request or get in touch.